A shop owner's inventory assistant must judge whether a mug will sell out, and its developer wants a printed trace of reasoning, calls and answers. Interleaved thinking, Claude's thinking between tool calls, can be read in the Messages API with summarized display. This Python request to Claude Opus 5.6 returns a tool result under the matching `tool_use_id`:

```python
client = anthropic.Anthropic()
tool_use_id = "toolu_01D7FLrfh4GYq7yT1ULFeyMV"

response = client.messages.create(
    model="claude-opus-5-6",
    max_tokens=16000,
    thinking={"type": "adaptive", "display": "summarized"},
    tools=[{
        "name": "get_record",
        "description": "Get a product or supplier record by ID.",
        "input_schema": {
            "type": "object",
            "properties": {"id": {"type": "string"}},
            "required": ["id"],
        },
    }],
    messages=[
        {"role": "user",
         "content": "Will product MUG-7 sell out before a reorder lands?"},
        {"role": "assistant", "content": [
            {"type": "tool_use", "id": tool_use_id,
             "name": "get_record", "input": {"id": "MUG-7"}}]},
        {"role": "user", "content": [
            {"type": "tool_result", "tool_use_id": tool_use_id,
             "content": "stock: 140, sales by week: 20, 35, 61"}]},
    ],
)

for block in response.content:
    match block.type:
        case "thinking" if block.thinking:
            print(f"Thinking: {block.thinking}")
        case "tool_use":
            print(f"Tool call: {block.name}")
        case "text":
            print(block.text)
```

The loop branches on `block.type`, skips empty thinking blocks, and prints each tool's name and any text.